Tomasz trains new warehouse staff and wants a short animated walkthrough of the returns process. Procedures change often, and he dreads redoing a whole clip to fix one number.

Claude's Motion template suits this. It is a starting point for an artifact, a piece of work that opens beside the conversation, and it builds animated explainers, charts, and walkthroughs from your content. Tomasz can ask Claude to change any detail, such as a word, a number, or the timing, and the rest stays as it was. When the animation is ready, he clicks "Export" to get an MP4 video.

Motion is in beta and available only on Team and Enterprise plans. It is on by default on Team. On Enterprise it is off until an owner turns it on, so Tomasz would need to ask an owner if his company uses that plan.